Attorneys using Hana's internal tool complain that it paraphrases contracts. They want the exact wording of the passages behind an answer, shown one at a time.

The `extract_relevant_clauses(doc_id, query)` method from the Claude Cookbook guide "Summarization with Claude" does this in Python. It looks up the chosen document and sends its full content, along with the query, to `claude-sonnet-5-5`. The prompt asks Claude to extract the most relevant clauses in their original legal language, separate them with `---`, and write the answer to the query.

```python
response = client.messages.create(
    model="claude-sonnet-5-5",
    max_tokens=8192,
    messages=[{"role": "user", "content": prompt}],
)
clauses = re.split(r"\n\s*---\s*\n", get_text(response).strip())
return [clause.strip() for clause in clauses if clause.strip()]
```

The helper `get_text` returns the reply's text. The regular expression cuts it at each `---` line, and empty pieces are dropped, which gives Hana a list to display item by item.